A plant may run software other than Microsoft 365, Oracle NetSuite, Infor M3 and Autodesk Fusion, the four connectors that the Claude for Manufacturing plugin supports. To let the plant decide what to do about those other systems, the plugin makes a single reporting pass over each one the plant named back in Step 1 of onboarding. That pass comes after the gaps list and only describes what is available; no connection is made during it. In the plugin's `onboarding` skill it is Step 12, Connector options.